# How to distribute Claude skills and plugins when admins provision everything

This procedure suits a Claude organization in which admins provision and users consume, a governance posture called "Admin curated". Skills are instructions that tell Claude how to do a specific task, and plugins are packages of skills plus connectors to tools such as GitHub or Slack.

1. **Set the policy.** In Organization settings > Plugins & skills (Policy tab), set Skills to On, User-created skills to Off, Skill sharing to Off and Publishing to Off. Users then cannot create personal skills, neither peer-to-peer nor peer-to-org sharing is available, and admins become the only supplier of skills and plugins.

2. **Pick a distribution route.** Admins have three: admin-provisioned skills, group-scoped plugins and a GitHub-synced marketplace.

3. **Provision cross-department skills for every user.** An org-wide branding skill released by the design team is one example. Once admins provision it for everyone, the charts that the Finance team creates follow the organization's branding guidelines. Performance review skills, which help managers draft self-reviews or compile peer feedback, also cut across departments. So does a company wiki, built by connecting Claude to a knowledge base and pairing it with skills that know how to search and synthesize it.

4. **Scope department plugins by group.** Plugin sharing to groups overrides a plugin's org-wide availability for the groups that an admin names, and it determines which groups see or auto-install the plugin. An admin can offer one plugin to the Legal group alone, or auto-install another for Engineering and keep it hidden from all other users.